Debugging often grows from hours to days when a team adds logging, deploys it and then waits for the failure to happen again. Each production deployment brings risk, and in high-traffic environments the debug logging affects performance. Anthropic weighs these costs against the valuable insights that extra logging and observability provide in its account of the instrumentation method, part of the article "Fix software bugs faster with Claude," published October 28, 2025.